**Omitting a value from the summary request alone isn't enough**

Some code strips the leftover-budget figure from the request that asks Claude for a summary, then adds it back on the next turn. That next turn fails with a 400 error, because it opens with the signed summary block. In the Claude API's on-demand compaction beta (`compact-2026-09-04` header), the restriction covers both the request that sets `compaction` and every request holding the block. The value to keep out of all of them is the task budget's `output_config.task_budget.remaining`.